The owner of a price-comparison tool reviews the bill from his inference provider and finds more model requests than he expected. His agents, on a self-hosted Claude Managed Agents server, open many store pages for each product that they compare.

Page reading accounts for extra requests. Agents read pages with the `web_fetch` tool, and on self-hosted Claude Managed Agents each fetch adds a model request. The inference provider bills for that request. An agent that fetches ten store pages therefore adds ten billed model requests. When estimating what a comparison costs, the owner should count the expected fetches and include one additional model request for each, charged by the inference provider.